Priya, a librarian at a small rural school, liked a general course on working with AI but kept having to translate it. Her budget is thin, she answers to several groups at once, and her work is driven by the school's purpose.

"AI Fluency for pK–12 educators" on Claude Academy does that translation. It builds on Anthropic's course "AI Fluency: Framework & Foundations" and adapts it specifically for the pK–12 educator context. In that context, limited resources, accountability to multiple stakeholders and mission-driven work create unique considerations for collaborating with AI. Priya would study the 4D Framework (Delegation, Description, Discernment and Diligence) as it applies to common tasks in education, and she would articulate her own values, goals and constraints so that later AI interactions start from the right context.